**How to add test users to a Linked billing app in the Claude Console**

A Linked billing app, part of the Claude Platform OAuth beta, lets a customer link an organization so that Anthropic charges it for the Claude API requests you bill to it. Before the app is live, only people on its **Test users** list can link. This procedure puts them on that list.

Two prerequisites apply to testing and publishing. You need the Admin role in your organization, and the app must already be set up for Linked billing.

1. In the Claude Console, go to the OAuth apps page and open the app.
2. Select the **Settings** tab and look under **Who can link** for the **Test users** list.
3. Type the email address of a tester's Claude account and click **Add**. Do this once for each tester.
4. Finish by clicking **Save changes**.

Collect the addresses carefully. The list has room for no more than 10 people, and every entry has to match the address on the Claude account exactly. Letter case is the one thing that is ignored. A plus suffix counts, so `name+test@example.com` and `name@example.com` are treated as two different addresses.

Tell each tester what to expect when they link. They link an organization in which they hold the Admin or Billing role, and until the app is live that organization can be the one that owns the app. Anyone who links while the app is not live also has to set a monthly spend cap of $50 USD or less.